A training coordinator at a university wants to reserve calendar slots so that three administrators can study a Claude Enterprise rollout together, one topic per meeting. He needs to know how many meetings to book and what to call each one.

The Claude Academy course "Deploying Claude Enterprise with confidence: The five decisions that shape your rollout" divides into seven parts, which gives him seven meetings. They come in this order:

1. The plan
2. Structure & Identity
3. Access
4. Governance
5. Spend
6. Visibility
7. Your rollout

Booking the meetings in that sequence keeps the group aligned with the course. Planning comes first, "Your rollout" comes last, and the five parts from Structure & Identity through Visibility fall between them. He should also leave room at the end for the course quiz, which Claude Academy lists at 10 minutes.